**Deletion of Claude prompt cache entries**

Cache deletion in Claude API prompt caching happens automatically and cannot be triggered by hand. A cached prefix expires after a minimum of 5 minutes of inactivity. The minimum lifetime is 5 minutes for standard entries and 1 hour for extended ones. After an entry passes its minimum, removal follows promptly, though not immediately, so those durations do not mark an exact moment of deletion.